During code review at a genealogy research site, a teammate flags what looks like a typo: two filter names in the Claude usage query end in "s" and the third doesn't. He proposes making them consistent.

The code is right as written. In `/v1/organizations/usage_report/messages`, the usage endpoint of the legacy Usage and Cost API, `models[]` filters by model and `service_tiers[]` by service tier, but the context window filter is the singular `context_window[]`. All three appear here:

```bash
curl "https://api.anthropic.com/v1/organizations/usage_report/messages?\
starting_at=2025-01-15T00:00:00Z&\
ending_at=2025-01-15T23:59:59Z&\
models[]=claude-opus-5-6&\
service_tiers[]=batch&\
context_window[]=0-200k&\
bucket_width=1h" \
  -H "anthropic-version: 2026-10-21" \
  -H "x-api-key: $ANTHROPIC_ADMIN_KEY"
```

This returns hourly usage for `claude-opus-5-6` on the `batch` tier in the `0-200k` context window. It requires an Admin API credential for a Claude Console organization, and new integrations should use the beta Usage and Cost Analytics API.